**I have an OAuth app on Claude Platform. What must it have before I can link a customer for billing?**

I'm new to this and about to write the code that sends customers off to approve.

**Answer:** Check the app's setup first. For Linked billing, the beta feature that bills Claude API requests to a customer's Claude organization, the OAuth app needs three things:

1. **Client authentication.**
2. **An operator service account.** This is your own service account, and your back end sends the customer-billed requests as this account.
3. **A default workspace.**

All three are prerequisites for linking and billing a customer, including the test customer you try the flow on first, which is a second Claude organization of your own.